**Q: My team is building a tool around livestreamed Zoom meetings. How do we read the stream's details, and is changing the stream different from changing its status?**

Those are three distinct operations in the Zoom Meetings API, listed under the Live streaming tag in the Meetings reference of the Zoom plugin for Claude (anthropics/knowledge-work-plugins):

```
GET   /meetings/{meetingId}/livestream          getMeetingLiveStreamDetails
PATCH /meetings/{meetingId}/livestream          meetingLiveStreamUpdate
PATCH /meetings/{meetingId}/livestream/status   meetingLiveStreamStatusUpdate
```

Reading the livestream details is the `GET`. Updating the livestream is a `PATCH` on that same path. Updating the livestream status is also a `PATCH`, but it goes to the `/status` sub-path, so the URL is what separates the two updates. The names on the right are operation IDs from Zoom's API Hub OpenAPI document, and the paths follow the base URL `https://api.zoom.us/v2`.